**Questions and answers on sections 6 and 7 of the Claude for Legal contributor agreement**

These answers draw on the Individual Contributor License Agreement v2.2 for Claude for Legal, the project owned and managed by Anthropic, PBC. In the agreement, a "Contribution" is an original work of authorship intentionally submitted for inclusion in, or documentation of, the company's products.

*Do I have to maintain or support what I contribute?*
No. Section 6 (Support and Warranties) expects support only as far as you wish to give it.

*Can I charge for support?*
Yes. The three options in section 6 are "for free, for a fee, or not at all."

*Am I promising that my Contribution is fit for use?*
Not by default. You provide it on an "AS IS" basis, without express or implied warranties or conditions of any kind. Fitness for a particular purpose is one of the disclaimed items, along with merchantability, title, and non-infringement, and the disclaimer is not limited to those four.

*Are there exceptions to that disclaimer?*
There are two: where applicable law requires otherwise, and where it is agreed to in writing.

*May I send in work that I did not create?*
Section 7 (Third-Party Work) allows it, as a submission to Anthropic, PBC separate from any Contribution. You identify in complete detail where it comes from and any license or other restriction you personally know of, including but not limited to related patents, trademarks, and license agreements.

*How must that work be marked?*
It carries a conspicuous marking that reads "Submitted on behalf of a third-party: [named here]".